**A mentoring conversation about one audit finding**

Two engineers are checking an eval that will decide between two prompts for a coding assistant built on the Claude API. The junior one has drafted a finding for the eval's author.

**Junior:** I wrote, "The labels are wrong in places and need redoing."

**Senior:** Which labels? The author can't act on that. "Some labels may be stale" has the same weakness. Compare it with "Case 14's expected answer looks stale - the library changed its default in v3." That one names a case ID and a cause. A file, a function or a transcript line would serve as evidence too.

**Junior:** So I cite the case and tell them to fix it.

**Senior:** Cite it, then build the finding from three pieces. Say what you saw, explain why it might matter, and propose one concrete change. After that, the author chooses.

**Junior:** Even if I'm sure?

**Senior:** You and I are outsiders here. The author almost always holds context we lack: a constraint, a deadline, or a deliberate trade-off. Perhaps they target the older library version on purpose. We are raising something worth a second look, and we aren't marking their homework. Open with "one thing that can cause trouble here is..."

**Junior:** I found this label by luck. How would they catch the next one?

**Senior:** Suggest a periodic habit. Give a strong model the cases, the rubric and a few graded transcripts, and ask it where a reasonable person would disagree with the label. The eval health checklist audits large case sets in three tiers, and its tier-3 auditor is that same practice scaled up.